A developer at a furniture retailer runs a chat assistant on the Claude API. Looking at the logs, he notices that every turn of a conversation sends the same long instructions and earlier messages again, and all of that text gets processed afresh each time.

Prompt caching is the Claude API cost lever for this pattern: it reuses tokens on subsequent turns instead of reprocessing them. In the checklist from the Claude Cookbook guide "Cost Optimization on the Claude API", it is the first lever to apply once the use case works on a capable model and has an eval and a measured baseline. He can track it through the API's `usage` block, where `cache_creation_input_tokens` counts tokens written to the cache and `cache_read_input_tokens` counts tokens read from it. Cache writes and cache reads are priced differently from ordinary input tokens.